**Q: Do I need a special command to start one of the Claude for Financial Services Skills?**

No command is needed. These Skills, which are in research preview for Claude for Financial Services users who sign up on the waitlist, work automatically when they are relevant. Claude decides which Skill to use from your request. Asking Claude to "Create a DCF model for Company XYZ" brings in the Discounted Cash Flow (DCF) modeling Skill, and asking for "comps analysis for ABC Corp" triggers the comps analysis Skill.

To guarantee that Claude uses a particular Skill, say so in plain language by appending an instruction such as "please use DCF skill":

```
Create a DCF model for Company XYZ, please use DCF skill
```